**Lifting a ban takes more than one word**

Last spring a concert ticketing startup stopped Claude from reaching a venue's seating service. The venue is a partner again, and the developer sends a one-field change from "block" to "allow". It comes back as `400`, and there is no error code.

The ban is a block entry, one of the two kinds of domain entry in a Claude Tag Bundle. The Claude Tag API, a beta for Claude Enterprise organizations only, normally lets an update omit fields. Switching the action is the exception, in either direction. A request that changes block to allow, or allow to block, must carry three `match` fields beside the new `action`:

- `ports`
- `methods`
- `path_patterns`

The developer decides what the allow entry should cover, then sends all three fields and `{"type": "allow"}` together in a single `POST /domains/{domain_id}` request.